**Deciding what to fix and how to be found in the Claude directory**

To prioritize fixes and features, the developer of a published Claude plugin can look at installs broken down by product surface and version. To refine a listing and reach new users, the developer can look at how often it is viewed and which searches bring people to it. Both sets of figures come from the analytics for live plugins that Anthropic announced with the directory submission portal on September 25, 2026.